To keep a cached style manual alive between lessons, the developer of a piano-teaching app runs a Ruby timer that sends dummy requests to Claude Opus 5.6. Lessons start every half hour, and the timer is one more thing to maintain.

Prompt caching on the Claude API lets the cache marker ask for a one-hour lifetime directly. In the Anthropic Ruby SDK, adding `ttl: "1h"` to `cache_control` gives the cache entry a 1-hour time to live (TTL), which is longer than the gap between lessons. The marker stays on the last text block of `system_:`, and `message.usage.cache_read_input_tokens` helps verify hits afterwards.

```ruby
message = client.messages.create(
  model: :"claude-opus-5-6",
  max_tokens: 16000,
  system_: [
    { type: "text", text: teaching_manual, cache_control: { type: "ephemeral", ttl: "1h" } }
  ],
  messages: [{ role: "user", content: "Plan a warm-up for a beginner" }]
)
```